**Worked example: comparing an assembly manual with a photo using Claude**

A furniture retailer's support tool holds two items in the Claude Files API: a PDF assembly manual and a JPEG photo of a half-built bookshelf. Each upload response contained an `id`, saved here as `manual_id` and `photo_id`. Those values go into the Messages API request as `file_id`, so neither file's content has to be sent again.

```python
response = client.messages.create(
    model="claude-opus-5-6",
    max_tokens=1024,
    messages=[
        {
            "role": "user",
            "content": [
                {"type": "text", "text": "Which step of the manual matches this photo?"},
                {
                    "type": "document",
                    "source": {"type": "file", "file_id": manual_id},
                    "title": "Bookshelf assembly manual",
                    "context": "Instructions shipped with the bookshelf kit",
                    "citations": {"enabled": True},
                },
                {
                    "type": "image",
                    "source": {"type": "file", "file_id": photo_id},
                },
            ],
        }
    ],
)
print(response)
```

The user message in this Python request mixes three content blocks. A `text` block asks the question. The manual travels in a `document` block, the block for PDFs and text files, and uses all three of its optional fields: `title` names the document, `context` supplies context about it, and `citations` set to `{"enabled": true}` (written `True` in Python) turns citations on. Dropping those three fields still leaves a valid block.

For the photo, an `image` block handles image analysis and visual tasks. It accepts JPEG, PNG, GIF or WebP files and uses the same `source` object of type `file`.

Both IDs come from the tool's own server-side records. Files are accessible to the whole workspace, so the tool never accepts a `file_id` from a customer, who could otherwise read content that someone else uploaded.